**We run Claude Code in a locked-down pod, and auto mode blocks it from requesting the host's credentials. How do we fix that?**

Fill in the Host containment entry of `autoMode.environment`, which needs Claude Code v2.1.257 or later. Left alone, it tells the auto mode classifier that you're on an ordinary developer machine or CI runner with open internet. For a container, VM, or pod that has an egress allow-list or neighbors Claude must not touch, the entry should state three things: which hosts are allowed, whether the cloud metadata endpoint is meant to be reachable, and which cloud project, cluster, or registry the task uses, under which identity. The identity matters for your block, since the classifier keeps refusing requests for the host's own credentials until the entry names it.